**Why does Claude's Python orchestration mode example print two answers when I only gave it one task?**

Its `if __name__ == "__main__":` block runs two turns on the same agent:

```python
agent = ModeAgent(MODEL)
print(agent.turn(task))
agent.set_mode(False)
print(agent.turn("Briefly summarize what you found above, no fan-out needed."))
```

`ModeAgent` is the example's agent loop, and it starts with orchestration mode on, meaning substantive work is fanned out to parallel subagents by default. The first printed answer is the result of your task under that mode. `set_mode(False)` then switches the mode off, and the exit notice is delivered as a mid-conversation system message with the next user turn. The second printed answer comes from that turn, which asks for a brief summary of the earlier findings.